**Q: Why does the StockPilot workshop have people open a pull request at the end? I assumed feedback went through a separate survey.**

In this workshop the pull request description itself serves as the feedback form. The submit-solution skill, a set of instructions for Claude in the GitHub repository anthropics/cwc-workshops, gives the PR two purposes: "The PR is how facilitators see what approaches people took, and the description doubles as the workshop feedback form." The committed change to `agents/starter/agent.py` shows facilitators how the attendee decomposed the StockPilot inventory agent. The description then records the attendee's answers about the hardest part of the workshop and the one thing they would change, alongside a summary of their decomposition.